**What defensive handling does my client need before I ship fine-grained tool streaming (`eager_input_streaming`) on the Claude API?**

Plan for three things. First, accumulate the input fragments into one string. Second, guard the JSON parse of that string so that a failure doesn't go unhandled. Third, have a path that returns unparseable input to Claude.

Two separate causes make this necessary. With fine-grained tool streaming, the API doesn't buffer or validate a tool's input before sending it, so the text can be partial or invalid JSON. A response that ends with the stop reason `max_tokens` can also cut a parameter off midway. Check the stop reason, and for a `max_tokens` cutoff decide whether to retry with a higher `max_tokens` or repair the partial input.